Your database tool hits a table lock and fails while Claude's script is waiting for rows. You can still answer the call by describing the failure in plain text, such as `"Error: Query timeout - table lock exceeded 30 seconds"`. The running script gets that string and is able to deal with it. For the Claude API's programmatic tool calling, where tools are invoked from code under `code_execution_20260120` or newer, the error text goes in the `content` of the `tool_result` block whose `tool_use_id` matches the failed call.